The **Authorization endpoint** field belongs to the Tunnel OAuth configuration, a Claude Enterprise connector setting that holds OAuth URLs for MCP servers reached through an MCP tunnel. Its value is the `https://` sign-in URL, such as `https://sso.example.corp/authorize`, written with the host and port that members' browsers use. The URL can be public or on the corporate network, but it can't be under `tunnel.anthropic.com`.